**Memories and the Update a Memory endpoint in the Claude API**

Memory stores are a beta feature of the Claude API. Each item in a store is a memory, represented by the `BetaManagedAgentsMemory` object: a text document that sits at a path inside the store. A memory therefore has both a path and an ID, and they behave differently. The path can change, while the ID stays fixed. Retrieving, updating and deleting a memory are all done by passing the ID.

Changes go through the Update a Memory endpoint:

```
POST /v1/memory_stores/{memory_store_id}/memories/{memory_id}
```

The first path parameter, `memory_store_id`, identifies the store that holds the memory and looks like `memstore_...`. The second, `memory_id`, identifies the memory being changed and looks like `mem_...`.

Two optional body parameters describe the change. `content` is a string or null that carries new UTF-8 text, up to 100 kB (102,400 bytes); when it is omitted, the stored text is left as it was. `path` gives the memory a new path, which renames it while its `id` is kept; when it is omitted, the current path remains. A request with only `path` is a pure rename, and a request with only `content` replaces the text at the same path.

A successful call returns HTTP 200 and the memory object, which has this shape:

```json
{
  "id": "id",
  "content_sha256": "content_sha256",
  "content_size_bytes": 0,
  "created_at": "2019-12-27T18:11:19.117Z",
  "memory_store_id": "memory_store_id",
  "memory_version_id": "memory_version_id",
  "path": "path",
  "type": "memory",
  "updated_at": "2019-12-27T18:11:19.117Z",
  "content": "content"
}
```

The `type` field is `"memory"`. The `content` field is `null` under `view=basic`, the default view for updates.